Claude Tag, which is Claude working in Slack channels, uses two kinds of session in a channel. The channel has its own session, which picks up a message when someone tags Claude at the channel's top level. If the task needs investigation, tools, or a longer exchange, it gets a working session in a thread under that message. From then on, the thread is bound to its own session.